**LetsFG books flights and hotels separately**

LetsFG, the travel booking plugin in the Claude marketplace, treats a flight and a hotel as separate bookings and not as a package. There is a wait between them: after the user books one, the other can be booked 24 hours later. The rule applies in either order, whether the flight or the hotel is booked first.